**Retry or fix: handling failed Claude batch requests**

Deciding whether a failed request from a Message Batch can be resent unchanged depends on its error type. A server error can be retried directly, while a validation error calls for a corrected request body first. With the Python SDK for the Message Batches API, separate the two by reading `result.result.error.error.type` on each `errored` result. The value that marks a body needing repair is `invalid_request_error`.

```python
import anthropic

client = anthropic.Anthropic()
to_fix, to_retry = [], []

for result in client.messages.batches.results("msgbatch_01HkcTjaV5uDC8jWR4ZsDV8d"):
    if result.result.type == "errored":
        if result.result.error.error.type == "invalid_request_error":
            to_fix.append(result.custom_id)
        else:
            to_retry.append(result.custom_id)
```